Before spending time on a side-by-side test, Arjun wants to know what a normal outcome looks like. He is a junior developer and half expects the cheapest setting in Claude Code to hand him a broken script.

The test gives one simple prompt, a script converting CSV to JSON and checked on a small sample file, to the same model at three effort levels: low, default and max. Effort controls how many resources the model spends, not how much it knows.

Two results are expected. The token totals shown by `/usage` should climb from the low run to the max run, and all three folders should contain a working converter. On a task this simple, then, Arjun should see the levels differ in how much work went in, while each one still delivers a functioning `csv_to_json.py`.